A freight broker named Samuel uses an agent to watch a shipping dashboard. The status icons beside each load are tiny, and in a full capture of the screen they are hard to tell apart. His developer looks for a way to enlarge just that corner.

The `zoom` action in the Claude Messages API browser toolset returns a cropped screenshot of a viewport region, scaled up for closer inspection. It is useful for small icons, buttons or text. The `region` field is an array of exactly four numbers, [x0, y0, x1, y1], in viewport pixels, and an optional `tab_id` is also accepted.

```json
{
  "region": [900, 120, 1100, 320]
}
```

The numbers use the same viewport-pixel space as a full screenshot, so positions read from a full capture of the dashboard can be used directly to frame the icons.